**Why the dashboard stops at twenty rows**

Kofi built a small status page for the agent jobs at his accounting software startup. The team has about sixty of them, yet the page shows only twenty, and he suspects a bug in his rendering code.

The number comes from the Claude API. The Managed Agents beta endpoint `GET /v1/deployments` is paginated, and its `limit` query parameter sets the maximum number of results per page. The default is 20 and the highest allowed value is 100, so Kofi raises it:

```bash
curl "https://api.anthropic.com/v1/deployments?limit=100" \
    -H 'anthropic-version: 2026-10-21' \
    -H 'anthropic-beta: managed-agents-2026-04-01' \
    -H "Authorization: Bearer $ANTHROPIC_API_KEY"
```

Once the team has more than 100 deployments, a single request can't hold them all. He will then pass the response's `next_page` cursor as the `page` parameter to fetch the rest.